Dashboards and past queries hold context about a user's data. Atlan says its plugin pulls that context out, adds detailed information to it and runs validation on it. The user can then keep the result on their own machine or save it to Atlan Trident, put questions to it, and go on to build a dashboard. This workflow belongs to Analytics Agent, which Atlan lists in the Claude marketplace.